**True or false: six claims about restoring self-hosted Claude Managed Agents**

**1. A restore always involves two releases.** False. A backup can be restored with no change of release, and then "old" and "new" in the steps both mean the release you run. Client writes since the backup started are discarded either way.

**2. Free disk space for one database is enough.** False. The current database stays until you delete it, so there must be room for two. Preparation also covers the old release's archive and settings, turning off idle cleanup and, on Kubernetes, a database administrator login that can create, rename and delete databases.

**3. Files API outputs can be collected once the restore finishes.** False for outputs written after the backup. They are lost, so download them while the new release is running. The `/workspace` files of sessions created since the backup are likewise lost unless you copy them.

**4. The second database that receives the backup is open to other roles.** True. Any PostgreSQL role can connect to a new database and read its live session text. Repeat the current database's `CONNECT` restrictions or default privileges, if it has them, immediately after creation.

**5. On Docker Compose, loading the backup commits you to the old release.** False. Until the databases are swapped, you can run `docker compose down` in the old Compose directory and then `docker compose up --build -d` in the new one to return to the new release.

**6. Access is arranged through Anthropic.** True. Request self-hosted access from your Anthropic account team. If your Claude Console organization has it already, sign in to the Claude Console and switch to that organization.